## Which package version removes the re-send step?

A hand-written Claude API loop in Python continues a paused turn, where a server-side tool reached its iteration limit, with code of this kind:

```python
if response.stop_reason == "pause_turn":
    messages.append({"role": "assistant", "content": response.content})
    continue
```

An application that uses the beta tool runner can leave the resumption to the runner, as long as the installed SDK is recent enough. Releases before the cutoff are not covered by this behavior. The cutoff is version 1.1.0 of the `anthropic` package.